**"Sent" and "received" from whose point of view? The thread message event names in Managed Agents are confusing me.**

From the point of view of the thread whose stream you're reading. Claude Managed Agents (beta) names message-direction events relative to that thread:

- `agent.thread_message_received`: another thread's message arrived on this thread.
- `agent.thread_message_sent`: this thread sent a message.

Take a primary agent that hands a code review to a subagent. On the primary thread's stream, that delegation is `agent.thread_message_sent`, since the primary thread is the sender. Open the child's own stream and the task appears as `agent.thread_message_received`, since the child is the recipient. A handler shared across streams has to know which thread it's attached to before it can interpret either event.